**Where does the team's CLAUDE.md go so everyone gets it?**

Put it in the repository root and commit it to the main branch. Anthropic's guide "Scaling agentic coding across your organization" recommends creating a project-level file named exactly `CLAUDE.md`, the file Claude automatically loads as context in a new Claude Code conversation, and checking it into git so it is shared across sessions and with the team. With the file at the root of the main branch, every developer who clones the repository automatically inherits the project's Claude Code configuration and context. The guide says that checking the file in turns individual Claude Code sessions into team-aligned development experiences.